# How Claude Code keeps plugins current

A Claude Code plugin adds skills, agents, hooks, and MCP servers to Claude Code on your machine, and a marketplace is the catalog you install plugins from. Automatic updating is a setting of the marketplace. When the marketplace that supplied a plugin has auto-update turned on, the plugin updates with no action from you: after a session starts, Claude Code refreshes those marketplaces and updates the on-disk copies of the plugins you installed from them.

Updating the files on disk and loading them are separate steps. To load the new versions in a session that is already running, run `/reload-plugins`. If you don't, they load by the next time you start Claude Code.

## Defaults by kind of marketplace

| Marketplace | Auto-update default |
| :- | :- |
| `claude-plugins-official` | On |
| Other official marketplace names, except `knowledge-work-plugins` and `first-party-plugins` | On |
| Marketplaces added from claude.ai | On |
| Most other marketplaces, including the community marketplace, third-party marketplaces, and local development marketplaces | Off |

A plugin such as `commit-commands@claude-plugins-official` therefore updates automatically under the default settings, while a plugin from a third-party marketplace doesn't until you turn auto-update on for that marketplace.

## Changing the setting

Each default can be changed per marketplace from inside a Claude Code session:

1. Run `/plugin`.
2. Go to the **Marketplaces** tab.
3. Select the marketplace to open its menu.
4. Turn auto-update on or off.